**Q: Beyond filling in tables, what analyst habits does the model-update skill in anthropics/financial-services ask for, say around a messy quarter or what other analysts expect?**

Three of its important notes address those habits. On other analysts, the skill tells Claude to check consensus after updating, to see how the revised estimates compare to the Street, meaning the analysts whose forecasts make up that consensus. On messy results, it says that if the quarter was noisy, Claude should separate signal from noise in the estimate changes. The third habit is record keeping: the model-update skill says to track the estimate revision history because "it shows your analytical progression".